Two moments in a sale create chores for Tom, a transaction coordinator on a busy real estate team. One comes when a home goes on the market and the listing has to be posted. The other comes when a deal goes under contract and he has to open a loop for it in Dotloop. He wonders whether a single tool handles both.

Zapier for Real Estate, a plugin listed in the Claude marketplace on claude.com, names both jobs. Its listing says that it can post new listings, and that it can open a Dotloop loop when a deal goes under contract. The condition on the second job is specific: going under contract is the point at which the loop is opened. That is the same moment at which Tom does it by hand today.